Forking the whole service looked unavoidable to the developer of a lab-notebook summarizer: one copy for research companies that qualify for zero data retention (ZDR), one for the rest.

A single workload can serve both groups of end customers. It looks up the company's recorded eligibility result for the customer and chooses that request's workspace from it. The mechanism depends on the platform:

- On the Claude API, the workload holds a credential for each workspace that it uses, such as a service account's federated token.
- On Claude Platform on AWS and Claude Models on Google Cloud (Anthropic managed), each request names its workspace.

One catch needs checking before the switch. Some resources are scoped to a workspace, so a workload that changes workspaces can't reach those resources in its old one. The developer checks which of the summarizer's resources are affected.